Checkout errors started climbing at an online shop about twenty minutes after a release went out, and the on-call engineer, Priya, has the code open in Claude Code. She wants to see what production is doing without guessing from the source alone. Her team monitors its systems with Dynatrace.

The Dynatrace plugin, listed in the Claude marketplace on claude.com, is built for this. It connects Claude Code to a user's Dynatrace environment and pulls real data directly into the session. The listing names three uses: investigating production issues, reviewing deployments and checking for vulnerabilities. Priya's problem touches the first two. With the plugin connected, she can investigate the checkout errors and review the recent deployment in her Claude Code session, using data from her own Dynatrace environment.